**Programmatic tool calling: what it is**

Programmatic tool calling is a server-side feature of the Claude API. It lets Claude compose several tool calls into a single script, and that script runs in the code execution container, the environment where the API executes code that Claude writes. The script replaces the pattern of standard tool use, in which each call is a separate round trip that brings its result back into Claude's context before the next call is made.